**Q: Just installed the S&P Global Plugin in Cowork. I can simply type what I want in ordinary English, with no special command, right?**

Right. After the S&P Global Plugin is installed in Claude Cowork, its skills activate automatically when they are relevant, so describing what you need in natural language is enough. If you prefer to invoke a specific skill explicitly, type / in the chat to see the available commands. You can also adapt the plugin to your firm's workflows, templates or terminology by clicking **Customize** while viewing the installed plugin. The README encourages that, saying the defaults are "a starting point, not a prescription."